Access to HR policies, real-time translation, brand guidelines and conversation coaching are among the needs for which staff across all departments built their own AI solutions on the Fuel iX generative AI platform. Separately, developers at the same company write software with Claude by way of GitHub Copilot, Cline and Claude Code, among other tools. Anthropic's customer story calls these the two key dimensions of the Claude implementation at TELUS.